An administrator holding a workspace ID such as `wrkspc_01JwQvzr7rXLA5AGx3HKfFUJ`, copied from the `anthropic-workspace-id` header of a Claude API response, may want to see which Developer API keys are scoped to that workspace. The Admin API makes the comparison possible, and it works even when the ID belongs to the organization's default workspace. The place to look is each Developer API key's `scope` field, where the ID of the key's workspace appears.